# Model capabilities in Claude for Foundation Models

Claude for Foundation Models is a beta Swift package that exposes Claude as a server-side language model in Apple's Foundation Models framework, on the iOS 27, macOS 27, visionOS 27 and watchOS 27 betas. A model is identified by a `ClaudeModel` value, which holds both an ID and a declaration of what that model accepts.

The declaration covers five things: sampling parameters, effort levels, adaptive thinking, structured output and image input. The package reads it to work out which fields belong in a request. This matters because a field that the model rejects produces a hard error.

Compiled-in constants such as `.opus5_5` arrive with correct capabilities, so they need no further description. An ID without a constant has to be described by hand. The package deliberately offers no shorthand that guesses capabilities:

```swift
let model = ClaudeModel(
  id: "claude-experimental-x",
  capabilities: .init(samplingParams: false, effortLevels: [.low, .high])
)
ClaudeLanguageModel(name: model, auth: auth)
```

Here `claude-experimental-x` stands for the ID being added, and `auth` is the app's credential setting.

## Effort as a capability

Five Claude effort levels exist: `low`, `medium`, `high`, `xhigh` and `max`. Every `ClaudeModel` states which of them its model takes, and some models take none. The level you use must be one that the model accepts. The declaration above lists only `low` and `high`.

To apply one level to all requests, set `fixedEffort:`:

```swift
ClaudeLanguageModel(name: .opus5_5, auth: auth, fixedEffort: .xhigh)
```

A pinned level wins over the framework's per-request reasoning hints. If a request carries no effort, the Claude API falls back to the model's default level, and that default is not the same across models.